# Questions about unexpected cost figures on a Claude apps gateway

These answers concern a Claude apps gateway with a `pricing` block in `gateway.yaml`, which sets a `multiplier` and per-model `overrides` rows for the spend meter. On v2.1.268 or later, the gateway also sends rates to Claude Code clients through the `modelPricing` managed setting.

**Why doesn't `/usage` show the rate of our failover upstream?**
For each model ID a client can request, the gateway sends the override row of the first upstream serving it, together with the `multiplier`. A rate that only a failover upstream charges never leaves the gateway. The gateway makes these additions only when the policy's `cli` block hasn't already set `modelPricing`.

**We wrote a row for a model, but developers see the standard rate scaled by our multiplier. Why?**
Check whether the first upstream serving that model ID has a `groups` list. In that case the gateway adds no row for the ID, so the client falls back to Claude Code's own rate (the model's standard rate if Claude Code recognizes the ID) times the `multiplier`.

**Why do fast mode requests cost the same as standard ones?**
An override row replaces the higher fast mode rate as well, so both kinds of request meter at the row's rates.

**Does a row reprice web search?**
No. Web-search requests keep the $0.01 list price, multiplied by `multiplier`.

**Why are developers reaching their caps sooner than before?**
A `multiplier` above 1 (10 is the ceiling) is a markup for metering more than the provider charges, as with internal chargeback. With an `admin:` block it applies to spend limits, so `multiplier: 1.2` counts 120% of the price. Markups require Claude Code v2.1.271 or later on every gateway replica, and developers need that version to see them.